Splitting API usage on Claude Platform into a research workspace and a customer-facing workspace involves two administrative jobs. The new workspaces have to be created, and the organization's users and developers have to be added to them, which an admin must do. For the first job only one role qualifies, so if you hold the user or developer role, take the request to an organization admin.